**TaskOutput tool removed from Claude Code**

TaskOutput, a tool that was already deprecated, was removed in Claude Code 2.1.277 on September 18, 2026. In its place, Claude read a background task's output file with the Read tool. Two related controls stopped working in the same release: the `taskOutputMaxChars` setting and `TASK_MAX_OUTPUT_LENGTH` no longer had any effect.